Consider a conversation started on the Claude API and continued on Amazon Bedrock, or one carried over to a second account. The history, thinking blocks included, should be sent in full, just as when changing models. Users of the Claude Agent SDK and Claude Code should also know that a 403 error can occur if the conversation originated in another organization. This guidance is part of preserved thinking, which controls reuse of earlier reasoning on supported Claude models.